**After I reported a job as `completed`, a delayed callback brought more output. Can another `tool_result` reopen the call?**

Drop that output. With async tools on the Messages API, a call can receive late results while it's running, but the final result closes the sequence: you send nothing more for that call afterward.

If more output is still expected, don't send the final result yet. A late result can itself have `status: "running"`, which delivers output while the work continues, although each such update costs a request and a response from Claude. When a running result has already carried the last output, end the call with a final result that has short `content`, such as `Job 12 has finished.`